Every apostrophe in a wine shop's tasting notes breaks the shell script that sends them to the Claude API. The script glues strings together into a JSON body for `curl`, and the developer has added three layers of escaping to keep long, multi-line text from corrupting the request.

Switching to the Anthropic CLI, `ant`, removes the hand-written JSON. The CLI builds the request body from typed flags, or from YAML supplied on stdin (standard input, such as a pipe). The long text can stay in its own file: writing `@path`, an at sign followed by the file's path, inlines that file's contents. The `@path` form works in two places, inside bodies passed on stdin and inside structured flag values. The developer saves the tasting notes to a file, references it with `@path`, and deletes the string-gluing code.